Midnight UTC on the first of the calendar month is when a Claude Enterprise member's spend count begins again. Between resets, the Spend Limits API reports what has accrued in `period_to_date_spend`, though a temporarily unavailable reading might show up there as `"0"`. For that reason the field suits information displays and should not be relied on as a transactional figure. The window behind this cycle is the `period`, whose only supported value is `monthly`; integrations should still treat the field as an open set.